`skills-2025-10-02` is the beta header value from the Claude Skills API's beta period. The Skills API is now out of beta and requires no beta header. Migrating off the header is optional: requests that still send it keep working and keep returning the beta response shapes. Once the header is removed, those requests switch to the current shapes.